To find out whether a branch breaks Anthropic's TypeScript SDK, CI takes the generated tests from the base and checks that they still type-check against the branch. It does so by running this script:

```sh
./scripts/lint
```

The job is named `detect-breaking-changes`. Before a push, contributors run `./scripts/format`, and pnpm is the package manager. These points are given in the `CLAUDE.md` guide of the anthropic-sdk-typescript repository.